`opentelemetry-api` needs to be at version 1.57.0 or later for OpenTelemetry tracing in the Anthropic Java SDK to work properly. Another dependency in the project can set it to a lower version. When that happens, the Java SDK may not send spans to the registered tracer provider, or may not send trace context to the Claude API. Upgrading the library to at least 1.57.0 is the fix.